# Decision guide: which Zoom OAuth flow fits the app

The `zoom-oauth` skill, part of the partner-built Zoom plugin in Anthropic's knowledge-work-plugins repository, picks an authorization approach from the kind of app being built. The recommendations below are the skill's own.

**Does the app automate Zoom tasks on your own account?** Choose Server-to-Server (S2S) OAuth. Its token lasts 1 hour and has no refresh, so the app requests a new token when it needs one. The production pattern, in `examples/s2s-oauth-redis.md`, caches the token in Redis.

**Is it a SaaS product that other Zoom users will authorize?** User OAuth is the match. For production, the skill points to MySQL storage with encryption (`examples/user-oauth-mysql.md`) and to middleware that refreshes tokens automatically (`examples/token-refresh.md`).

**Will it run as a mobile app or a single-page app (SPA)?** Such an app is a public client, meaning that it cannot keep secrets, and PKCE (Proof Key for Code Exchange) is required for it. The OAuth `state` parameter supplies CSRF protection.

**Is the target hardware without a browser, such as a TV or a kiosk?** The device authorization flow applies, and `examples/device-flow.md` gives a complete polling implementation.

**Is it a Team Chat bot?** Use client authorization, also called the chatbot flow. Its pattern resembles basic S2S OAuth, but the grant type differs and the scopes are specific to chatbots.

| App | Grant type |
|---|---|
| Own-account automation | `account_credentials` |
| SaaS for other users | `authorization_code` |
| TV or kiosk | `urn:ietf:params:oauth:grant-type:device_code` |
| Team Chat bot | `client_credentials` |